A new operations coordinator at a company on a Claude Team plan notices that Claude already builds spreadsheets, follows a company-wide report procedure, and uses a checklist that her teammate wrote. She wonders where all of this comes from.

Each is a skill, meaning instructions, scripts, and resources that Claude loads for a specific task. Skills in the Claude apps have four kinds of origin:

* **Anthropic skills** are pre-built for creating Excel, Word, PowerPoint, and PDF documents and activate automatically when relevant.
* **Partner skills** come from Anthropic's partners and work with their MCP connectors, which link Claude to external services and data.
* **Organization-provisioned skills** are deployed organization-wide by an Owner on a Team or Enterprise plan.
* **Custom skills** are ones you create for specialized workflows.

Her spreadsheets match the first kind, the company-wide procedure the third, and the checklist the fourth.